**Lecture notes: where each protection of a Claude Enterprise MCP tunnel stops**

Three layers guard a request that Claude sends to a private MCP server through an MCP tunnel, the Claude Enterprise feature that protects traffic between Anthropic and the tunnel stack running in your network. Each layer is best learned together with its limit.

**Layer one: the outbound connection.** The tunnel client opens a TLS connection outward and proves itself with a connect token. Requests cross Anthropic's content delivery network (CDN) and ride that connection to your proxy. A client that lacks a valid token receives none of your tunnel's requests.

**Layer two: the TLS session.** This encryption runs from Anthropic to your proxy through the tunnel and covers no other hop. Anthropic checks the proxy's server certificate against the tunnel's certificate authority (CA) certificates, ignoring revoked and expired ones, and refuses to connect when the tunnel has no CA certificate. The CA's private key and the server certificate's private key remain in your hands. As a result, networks and systems in between can neither read nor alter MCP payloads, and a routing fault can't deliver your request to some other customer's proxy. Those systems can still drop traffic.

**Layer three: OAuth.** Every MCP server has its own sign-in, which blocks unauthorized use of MCP tools by traffic that has already arrived at the server. The layer is needed because the TLS session is no proof that Anthropic sent a request. Anthropic restricts tunnel access, and that keeps out callers on the internet, yet a system sitting between Anthropic and your proxy can still send the proxy requests of its own. Each server therefore has to authenticate its callers.